Contracting below the federal level, at state and local agencies, can be searched from Claude through four tools. Search_State_And_Local_Contract_Opportunities is the one for opportunities, Search_State_And_Local_Contract_Awards for awards, Search_State_And_Local_Contract_IDVs for IDVs and Search_State_And_Local_Contract_Vehicles for contract vehicles. The provider of this state and local set is GovTribe, the procurement data integration in the Claude marketplace.